**What to type to get a desktop sorted by content**

Asking for a desktop cleanup takes only two sentences: one that requests help organizing, and one that says to judge files by what is in them. A wording that does this is "Please help organize my desktop. Evaluate all of the scattered files and organize based on the contents inside of them." Send it to Claude in a task started from Claude Desktop. Claude needs access to your desktop to act on it, and the app must remain open while the files are sorted.